A museum's digital team runs an exhibit-label drafter on Claude Platform on AWS and plans a short trial of a safeguards beta. The rollback idea is simple: flip the settings back afterward and assume that anything stored along the way disappears.

That rollback doesn't work as imagined. Getting access to Enterprise Frontier Safeguards (EFS), in beta, means that workspaces configured to retain data may keep copies of API requests and responses. This holds whether a workspace uses Anthropic-managed storage or the museum's own bucket. Reconfiguring workspace or organization settings later doesn't remove copies already kept. The team should therefore check which of its workspaces retain data before accepting the EFS terms, since acceptance changes more than the workspaces planned for EFS. Removing the organization's access isn't self-service either, and requires contacting the Anthropic account team.